**Binder Gauntlet: network needs**

A Binder Gauntlet run, which designs de novo miniprotein binders using Claude Code and open-source tools, needs no network access from those tools. The target files and model weights are fetched in advance, and on a cluster the weights are baked into the image. The guide notes one connection that remains: the Claude Code session itself still sends what it reads to the model service.